**Comparing the Two Halves of the Cardboard Plugin's Toolset**

Cardboard, the AI video editor listed in the Claude marketplace for turning raw footage into finished videos such as product demos, vlogs and event recaps, publishes the names of the tools its plugin provides. The names fall into two groups: tools concerned with projects, timelines and jobs, and tools concerned with handling and analyzing media.

The first group covers projects, timelines and jobs. Its project tools are `create_project`, `list_projects` and `project_status`. Its timeline tools are `apply_timeline`, `check_timeline` and `print_timeline`. For export and jobs it has `export_video`, `job_status` and `cancel_job`, and it also includes `account_usage` and `docs`.

The second group deals with the footage and audio themselves. It includes `list_media`, `probe_media`, `download_media` and `capture_web_page`; the two detection tools `detect_scenes` and `detect_silence`; `caption_from_transcript`; the tools `filmstrip`, `grab_frame`, `look` and `matte_media`; and the audio-named pair `measure_loudness` and `process_audio`.

By count, the project, timeline and job group has eleven of the listed names and the media group has thirteen. Several names come in families that share a noun: three end in `_timeline` (`apply_timeline`, `check_timeline`, `print_timeline`), four end in `_media` (`list_media`, `probe_media`, `download_media`, `matte_media`), and two end in `_status` (`project_status`, `job_status`).